**Q: What skills will I actually have after finishing AI Fluency for Scientists?**

The Claude Academy course AI Fluency for Scientists (beta) names three outcomes. By the end, you should be able to:

1. Get help analyzing sensitive data without sharing the data itself.
2. Ask for answers that you can check, where the code, the assumptions and the sources are shown to you.
3. Hand off an entire workflow, then test whether the result deserves your trust.

The second and third outcomes both involve verification: one applies to individual answers, and the other applies to a workflow you have delegated. The course teaches these skills mostly through hands-on exercises in Claude.